**I'd love to follow the discussion on file pickers for MCP tools. Who runs it, and where do people talk?**

Den Delimarsky of Anthropic (GitHub handle @localden) leads the Model Context Protocol (MCP) File Uploads Working Group, which is the group defining how tools and elicitation requests declare file inputs. For chat, the Discord channel is `#file-uploads-wg`. The group also holds a working session on a biweekly schedule. Each session runs 30 minutes and is used for technical discussion and proposal review. The other listed members are Nick Cooper of OpenAI and Olivier Chafik of Anthropic, who champions the SEP-2356 proposal.